Everyone on Ingrid's data tooling team can test code review against past bugs except her. She has a Claude subscription and a current install, and she works in the same repository. The difference is a set of shell dotfiles she copied from a former colleague.

Claude Code's `/eval-builder` command, which runs `/code-review` on old pull requests to see which bugs it misses, requires telemetry to be left on. These settings turn `/eval-builder` off:

```text
DISABLE_TELEMETRY
CLAUDE_CODE_DISABLE_NONESSENTIAL_TRAFFIC
```

A few other settings have the same effect, so these two aren't the complete list. Ingrid finds `CLAUDE_CODE_DISABLE_NONESSENTIAL_TRAFFIC` in the borrowed dotfiles and removes it so that telemetry stays on.

`/eval-builder` is in public beta. It also needs Claude Code v2.1.346 or later and a Claude subscription, since API keys aren't supported.